Choosing between two Claude Code features starts with the problem at hand. An engineer who wants more tasks in progress at the same moment needs additional full instances in separate Git worktrees, and those are parallel sessions. An engineer who wants a session to stay on its own task needs a scoped helper inside that session, with separate context and limited tools, and that is a subagent.